**Our operations team hasn't switched to unified Claude yet. What should I capture now so I have something to compare against later?**

Build the baseline from three Claude Enterprise sources before the team moves to unified Claude, which combines chat and Claude Cowork. The spend report, a CSV exported from the Analytics dashboard for up to 90 days back, gives their spend, requests, tokens, and models. Analytics API activity data adds conversations, files uploaded, artifacts created, and connector use by day; only the Primary Owner can turn the API on. A smart report run on chat, which Claude writes from a sample of sessions, shows the kinds of output and the spend attached to each. Smart reports are off by default and shouldn't be used for individual performance evaluation or employment decisions.